A news publisher's site-maintenance agent, running on Claude Opus 4.6, handles both tricky refactors and trivial typo fixes. After the developer required a second opinion before any first edit, refactors improved, typo fixes picked up needless consults, and overall results barely moved.

That resembles Anthropic's testing of its Opus checkpoint prompt for the beta advisor tool, in which an executor model consults an advisor model. The checkpoint pushes design consults and requires an advisor call before the first state-changing action. A close variant raised pass rates by roughly 7 to 10 percentage points on tasks where the Opus executor had been under-calling. It also produced over-calling on tasks whose first action needs no planning, leaving a mixed workload roughly flat. The exemption for read-only commands came after measurement.

The developer should keep the checkpoint only if transcripts without it showed helpful consults being skipped.